Anthropic's page for the "Claude Rearview Roadmap Review: December 2026" webinar gave the company's reasoning for the session. It said that Claude ships across chat, Cowork, Claude Code and the Claude Platform every month. It also said that an organization's rollout plan depends on knowing what has changed and what matters the most, and that release notes can't tell an organization which changes matter for it.